**Q: After brainstorming pivots with the Bio-Research plugin's problem inversion method, do I just pick whichever is easiest to carry out?**

Ease of execution is only one of five criteria. Phase 4 of the workflow in the Problem Inversion Strategies reference, called Evaluate Alternatives, has you judge every alternative you generated on the full set. Scientific value asks how interesting the alternative is. Feasibility asks how hard it is to execute, and timeline asks how long it will take. Impact compares it with your original plan. The last criterion, your advantage, asks whether you still have an edge in the new direction.